**Q: Is there a rule of thumb for matching workloads to `low`, `medium` and `high` effort on Claude?**

Yes, a general one. Effort sets how many tokens Claude spends on a response, and the three levels map to work like this:

- `low`: simpler tasks where the best speed and lowest cost matter most, such as subagents.
- `medium`: agentic tasks that have to balance speed, cost and performance.
- `high`: complex reasoning, difficult coding problems and agentic tasks.

Treat that as a fallback. Where a model has its own recommended effort levels and they differ, follow the model's recommendation. Claude Opus 5.6 and Claude Sonnet 5.6 should start at `medium`, for example, while Claude Fable 5.2 should start at `high`.